**Q: Honestly, I'm not sure who my search competitors even are. My understanding is that `/seo-audit` in the Marketing plugin can find some for me. Is that right?**

Yes. Competitors are an optional input to the `/seo-audit` skill in the Marketing plugin of Anthropic's anthropics/knowledge-work-plugins repository. When you name none and the audit type requires competitor data, the skill tells Claude to use web search to identify 2-3 likely competitors based on your domain and keyword space.

Both conditions matter: the search applies only when you supplied no competitors and the chosen audit type needs them. If you already have rivals in mind, you can give them as domains or as company names.